A developer working on a long-lived assistant notices that a session sticks with the system prompt from its very first request. He has been starting new sessions just to get the prompt built afresh.

In the Python Agent SDK, a session records its system prompt on the first request and reuses it. Setting the optional `snapshot` field to `False` rebuilds the system prompt on every request instead. The field exists on both `SystemPromptPreset`, which uses Claude Code's preset prompt, and `SystemPromptCustom`, which carries your own text, and it requires `claude-agent-sdk` v0.2.153 or later.

```python
from claude_agent_sdk import ClaudeAgentOptions

preset = ClaudeAgentOptions(
    system_prompt={"type": "preset", "preset": "claude_code", "snapshot": False},
)

custom = ClaudeAgentOptions(
    system_prompt={
        "type": "custom",
        "prompt": "You are a release assistant.",
        "snapshot": False,
    },
)
```